**`stop_reason: budget_reached` has a second cause**

`budget_reached` as the `stop_reason` of a Claude Managed Agents (beta) session normally signals that list cost, priced at public rates, hit the cap. It can also appear when the session's usage comes to include a model with no list price, since the budget can no longer measure spend. Changing the budget is rejected in that case. Removing it resumes the session, and removal is one-way. In Python:

```python
unbudgeted_session = client.beta.sessions.update(session.id, budget=None)
```